Read, plan, act, observe: these four steps make up the agentic loop in Claude Code, Anthropic's agentic coding tool. A newcomer giving the tool a first task installs the CLI, aims it at a real repository, and runs this loop on a live bug. Anthropic teaches that sequence in its webinar "Claude Code: Foundations".